**How do I get a live feed of what's happening in just one thread of a Managed Agents session?**

Call the Stream Session Thread Events endpoint, a beta endpoint in the Claude API: `GET /v1/sessions/{session_id}/threads/{thread_id}/stream`. It delivers the events of a single thread within a session as server-sent events, so your client keeps the connection open and reads each event as it comes. A typical request sends the beta header for Managed Agents:

```bash
curl https://api.anthropic.com/v1/sessions/$SESSION_ID/threads/$THREAD_ID/stream \
    -H 'anthropic-version: 2026-10-21' \
    -H 'anthropic-beta: managed-agents-2026-04-01' \
    -H "Authorization: Bearer $ANTHROPIC_API_KEY"
```

Each item on this stream belongs to the thread named in the URL.